**Who gets a denial and who gets an error when a safety check blocks the classifier**

If an API safety check stops auto mode's classifier request in Claude Code, Claude normally receives a denial. That holds for interactive sessions and for the main conversation in a `-p` run. One case can differ: a background subagent asked for the action, the run is `-p`, and `permissions.denyInsteadOfPrompting` is off. There the action may fail, while the subagent continues its work. The error result contains:

```text
Agent aborted: auto mode classifier request refused by the safety safeguard in headless mode
```